Many chats and tasks can vanish together, without notice and without any way to recover them, soon after Claude Desktop on third-party (3P) first starts on version 6.28899.2 or later. These are idle sessions that older versions held beyond the retention period. Administrators who want them deleted need to do nothing. Those who need certain users' sessions preserved must change the configuration for those users ahead of the device update. The behavior applies where `chatSessionRetentionDays` or `taskSessionRetentionDays` is set.